**`disableWorkflows` and `allowedProviders` across multiple settings sources**

`disableWorkflows` set to `true` keeps Claude Code dynamic workflows off, and `allowedProviders` set to `["anthropic"]` blocks LLM gateways and cloud providers on Claude Code v2.1.285 or later. Whichever key an organization chooses, it belongs in every source that delivers managed settings. If the organization uses a managed settings file and server-managed settings together, for instance, the admin sets the same key in both.